**When a Common Room team report looks wrong: a guide to reading the numbers**

The manager-report skill in the partner-built Common Room plugin (anthropics/knowledge-work-plugins) builds reports for sales managers from `commonroom_query_analytics`. It explains several results that can look like mistakes.

**A rep, week or segment has no row.** Read the value as 0.

**One team shows up as several rows.** A `team` row reflects each rep's own team, so sub-teams are listed separately. Roll them up if the manager thinks of them as a single team.

**The team total seems high.** Team totals are sums of per-rep values. A contact that two reps worked is therefore counted twice.

**Weekly rows add up to more than the whole window.** The `records` metric counts a record once per rep per period, so the weekly figures can exceed the figure for the full window.

**Open tasks don't line up with completed tasks.** They measure different things. `tasksMarkedDone` and `tasksDisqualified` count segment tasks a rep completed or disqualified, grouped by `rep`, `team`, `segment` or pairs. `tasksOpen` and `tasksAssigned` count tasks assigned now, from the latest daily snapshot; they take `time.asOf` and group by `rep` or `team`.

**A rep counts as active without acting.** `repsActive` includes reps with any action or page view, while `repCount` is the number of reps covered. Both are queried with the grouping `[]`, and `repCount` also allows `team`.

**The query returns a 400.** The error message names the allowed combination. The skill tells Claude to fix the query and retry once.